`client.beta.sessions` in the TypeScript SDK has `list`, `delete` and `archive` methods for managing Claude Managed Agents sessions. Calling `list()` returns sessions and can be done with no arguments. The `delete` method deletes a session and `archive` archives one; each of these two takes the session ID. All three sit in the beta namespace.

```typescript
const sessions = await client.beta.sessions.list();

// Delete a session
await client.beta.sessions.delete("sesn_011CZxAbc123Def456");

// Archive a session
await client.beta.sessions.archive("sesn_011CZxAbc123Def456");
```